`user.interrupt` is the client-sent event that interrupts a running session in Claude Managed Agents. It travels through the ordinary event-sending call, just as a user message does. In the TypeScript SDK, that call lives under the `client.beta` namespace and takes the session ID plus an `events` array:

```ts
await client.beta.sessions.events.send(session.id, {
  events: [{ type: 'user.interrupt' }],
})
```

The event object shown here needs only its `type` field to request the interruption.